Checking `input_examples` (the optional sample inputs on a Claude API tool definition) against the tool's `input_schema` is the developer's responsibility. The API usually rejects an invalid example with a 400 error, but that check isn't guaranteed to run. In some cases, such as when the schema contains a `pattern`, the API skips it, and the invalid example is passed along to Claude. Validating every entry yourself before sending the request covers both situations.